**What exactly is Superpowers? I keep seeing the name come up around Claude Code.**

Superpowers is a plugin in the Claude marketplace, where it is listed as a core skills library for Claude Code. The listing's summary names four areas: test-driven development (TDD), debugging, collaboration patterns and proven techniques. According to that same listing, Superpowers is a comprehensive skills framework that teaches Claude structured software development methodologies. In practice, that means it gives Claude defined ways of working through a development job, such as writing tests first or investigating a bug's cause before changing code. You call its skills with slash commands like `/brainstorming` and `/execute-plan`.